"Could we pick an older model and avoid the pre-release label?" asks the product manager of a budgeting app for iOS 27, who would like the Claude integration to count as stable before launch.

Changing models does not help. The app relies on Claude for Foundation Models, the Swift package that brings Claude into Apple's Foundation Models framework, and this support is in beta on every model. The status is the same for `claude-opus-5-6`, `claude-sonnet-5`, `claude-haiku-4-5-20251001` and the rest. It is offered on the Claude API through the Messages API, with beta status across all models.

The package targets the server-side language model API that arrived in the OS 27 betas, and its APIs might change during the beta. It needs Xcode 27 (beta) and iOS 27, macOS 27, visionOS 27 or watchOS 27, all in beta. The team can choose its model on other grounds and plan for possible API changes.